**What a create request accepts**

A create request, which starts a message thread in the Claude Messages API, takes every async tool result that a request without `thread` would take. For that reason, replaying the conversation in a new create request, with the result included, recovers from the 404 `thread_not_found` error. The recovery isn't necessarily permanent. The new thread can expire as well, and some threads return the error again on each request that brings a later result.